An operations lead at a software company wants Claude to use the organization's project naming rule everywhere. Her plan so far is to repeat the rule in a dozen channels, one at a time.

Claude Tag has workspace notes for this kind of fact. They are memory notes, meaning notes Claude can use in later threads, that cover the whole workspace rather than one channel. An organization-wide naming rule is a typical example. Claude can use workspace notes in every channel, private ones included.

Two limits matter. Claude adds workspace notes only from public channels, so she should raise the naming rule in a public channel and not a private one. Claude is also designed to save there only what is useful in every channel and what no channel would mind everyone in the workspace reading.